Last spring a paralegal copied a colleague's homemade skill onto his laptop by hand. Now he wants to remove it with the same command that his team uses for other community skills, and he asks whether that will work.

The `uninstall` skill of the Legal Builder Hub plugin, part of Anthropic's claude-for-legal repository, tells Claude to uninstall only community skills installed through the hub. To establish that, Claude is to check two records: the installed starter pack table in CLAUDE.md and the install log at this path:

```
~/.claude/plugins/config/claude-for-legal/legal-builder-hub/install-log.yaml
```

If the named skill is not recorded there, the instruction is to refuse and tell the user. Unless his hand-copied skill appears in those records, the paralegal should expect a refusal from this command.